**Why folder paths and a user name reach your gateway**

Session details like folder paths and a user name can appear in requests that Claude Desktop on third-party (3P) sends through your LLM gateway to your model provider. They are part of requests that ask the provider to review Claude's actions, which is where sessions get the review by default. Both the gateway and the provider receive this description of the session. The review is the safety check of **Auto mode**, which blocks actions that it judges risky.